Two train cases for a trivia-question generator on the Claude API fail because the answer is given away in the question, one about Canberra and one about the saxophone. The developer's draft patch reads: "Do not reveal Canberra or saxophone in the question."

Eval hill-climbing steers its analyzer subagent with the principle "generalize, don't memorize": a change describes the failure behavior and leaves out the failure content. Pasting specific nouns or phrases from train cases (the ones read while iterating) into the prompt is the fastest route to an overfit change, which helps train and does nothing for held-out cases. A better patch states the behavior: never include the answer, or a word derived from it, in the question text. That rule can carry over to the test set, whose delta against the starting point is the number that counts.